**`media_type` and `data` in a Claude base64 image source**

`media_type` and `data` are the two fields that accompany `"type": "base64"` in the `source` of a Claude API image block. `media_type` names the image format, such as `"image/png"` for a PNG file. `data` holds the picture as a base64-encoded string. Both belong inside `source`, one level below the block's own `"type": "image"`. In Python, with the encoded string stored in `image_data`, the complete block reads:

```python
{
    "type": "image",
    "source": {
        "type": "base64",
        "media_type": "image/png",
        "data": image_data
    }
}
```